**Built-in browser: platforms and plans**

Claude's built-in browser, which Claude uses to visit pages beside your conversation, comes with Claude Desktop for macOS, Windows, and Linux (beta). It's available on Pro, Max, Ultra, Team, and Enterprise plans, unless your organization's owner has turned it off. Keep the desktop app open and online while Claude browses. That requirement holds even if the task itself runs in the cloud.